To find out quickly whether a Claude API app is benefiting from prompt caching, look at the responses and confirm that `cache_read_input_tokens` has a value other than zero. Then inspect the request side: breakpoints for the cache need to be in place, and nothing dynamic may appear inside the prefix being cached. Together these three conditions make up the quick cache health check.